**Building context from one Claude conversation to the next**

Work that stretches over many separate conversations benefits when context accumulates between them. Every Claude user gets recall of what was said earlier in the same chat, but carrying context across different chats takes a paid plan. Subscribers on Pro, Max, Ultra, Team or Enterprise have two tools for building that cross-conversation context: Claude's memory and project summaries.